# A conversation during an MCP tunnel leak check

A connect token for a Claude Enterprise MCP tunnel has leaked and been revoked. The engineer and the Owner are assembling the list of certificate authorities (CAs) that should be on the tunnel.

**Engineer:** One install printed no CA fingerprint at all, and it has connected to this tunnel before.

**Owner:** Then its old fingerprint goes on the list from our records. A proxy can use an old CA that the command doesn't print. The same applies if such an install prints a fingerprint I can't find under **Certificates**.

**Engineer:** What about a CA replacement that failed or isn't finished?

**Owner:** That counts, and so does a lost CA, provided a proxy might still serve the old server certificate. Proxies on added hosts are included.

**Engineer:** Suppose we never wrote the fingerprint down.

**Owner:** That CA can account for one certificate only if three things are true together. One of those cases applies, or a return to the old CA. A running proxy might still serve it. And we have no record of its fingerprint. Then I revoke no certificate on the tunnel, contact our Anthropic account team, and check the tokens anyway.

**Engineer:** I found the record, so that exception is out. How does the comparison look?

**Owner:** No certificate or token is unknown, but our own CA was revoked. Calls will fail until it's replaced.

**Engineer:** Do I start on the CA?

**Owner:** Not yet. Because a connect token leaked, new connect tokens get deployed first. After that, you follow the procedure for a revoked CA.